An identifier given by a user could refer to an invoice or to a bill in the connected ERP, so both TRES queries may be needed to resolve it. Invoices (`erpInvoices`) are checked before bills (`erpBills`) unless the user called the item a "bill", which flips the order. An empty result from the `id` lookup is followed by a second attempt using `freeText: $userInput`. This resolution step opens Branch B of the `tres-invoice-bill-matching` skill in the TRES Finance plugin for Claude Code.